**Signs of over-enforcement in a Claude Code setup**

If your Claude Code configuration has reached forty enforced rules, most of them are likely preferences rather than absolutes, and Claude could have judged those without enforcement. `Prefer named exports`, for example, has plenty of exceptions and fits `CLAUDE.md`, where guidelines live. The reason for restraint is practical: anything enforced misfires occasionally and needs a person to look after it. That holds at every scope (personal, repo, or organization), so reserve hooks and deny rules for a short list.